**Which server, what default, which exceptions**

Three decisions shape how a Go request exposes an MCP server's tools to Claude: the server to draw from, the setting that applies to tools in general, and any setting that applies to one named tool. With the beta MCP connector they map to `MCPServerName`, `DefaultConfig` and `Configs`. All three live on `anthropic.BetaMCPToolsetParam`, which is wrapped in `anthropic.BetaToolUnionParam` as `OfMCPToolset`.

```go
toolset := &anthropic.BetaMCPToolsetParam{
    MCPServerName: "my-server",
    DefaultConfig: anthropic.BetaMCPToolDefaultConfigParam{Enabled: anthropic.Bool(false)},
    Configs: map[string]anthropic.BetaMCPToolConfigParam{
        "search_tickets": {Enabled: anthropic.Bool(true)},
    },
}
tools := []anthropic.BetaToolUnionParam{{OfMCPToolset: toolset}}
```